### Tool search fields that an LLM gateway must accept from Claude Code

Claude Code's default requests include tool search fields: `tool_reference` blocks, `defer_loading` fields on tools, and the `anthropic-beta` header that switches them on. Versions earlier than v2.1.304 kept tool search disabled behind a gateway until `ENABLE_TOOL_SEARCH` enabled it. If you route through an LLM gateway by way of `ANTHROPIC_BASE_URL`, confirm that the gateway accepts those fields and that its upstream does too. The symptom that should prompt this check is every request failing with `Connection dropped`.